Need your terminal back while a Claude Managed Agents session is open in a chat? You can step out without stopping the session, because it goes on running once the chat is closed. This applies to the chat view started by `ant beta:sessions connect "$SESSION_ID"`, as used with a self-hosted server on Docker Compose. The way out is to press Ctrl+C in that terminal.